List the members of a mention group is a Zoom team chat API that forms the entire API list of one classic OAuth scope. The Zoom plugin for Claude, kept in Anthropic's knowledge-work-plugins repository, documents that scope with the description "View team chat channels as a member". The name of this single-API scope in the `chat_channel` family is `chat_channel:read:member`.